Closing a period, reviewing variances, aging and reconciliations, reporting on cash, and producing financial reports are all tasks that one Claude marketplace plug-in is described as covering with live NetSuite data. The same plug-in provides financial narratives that its claude.com listing calls "board-ready" and that come with clear next actions. That plug-in is NetSuite Finance Analyst, and it depends on the NetSuite AI Connector Service.